**Terraform or the Claude Tag API directly?**

*Q: Claude Tag config as code: Terraform, or straight API calls?*

Pick based on how you already work. Anthropic's Terraform provider fits two situations: your other configuration already lives in Terraform, or you want to read a plan before Claude's settings in Slack change.

If you run a pipeline of your own, skip Terraform and sync the settings from version control with the Claude Tag API. Both routes end at that API, because the provider's `anthropic_beta_claude_tag_*` resources call it for you. Either way you need a Claude Enterprise organization, and the Claude Tag API is a beta feature.